**Beta badge, Beta token and Connect tokens on a claude.ai tunnel page**

The **Beta** badge, the **Beta token** label and the **Connect tokens** section are what to check on an MCP tunnel's page in claude.ai. A research preview tunnel shows the badge, shows **Beta token**, or has no **Connect tokens** section, and any one of these is enough. If you own such a tunnel, read "Upgrading from research preview" first, before working with a Claude Enterprise tunnel release.